**Same prompts, different results after an upgrade**

After pointing a spreadsheet-formula helper at Claude Sonnet 5.6, a developer sees answers to his hardest test cases change, though no prompt was touched. His requests never said how hard the model should work, because the Claude Sonnet 5.5 behavior suited him.

The setting to check is effort. Claude Sonnet 5.6 (`claude-sonnet-5-6`) launched on December 21, 2026 with thinking always on and a default effort of `medium`. Claude Sonnet 5.5 defaults to `high`. A request that leaves effort unset therefore ran at `high` on the older model and runs at `medium` on the newer one.

Anthropic's advice for anyone relying on the Claude Sonnet 5.5 `high` default was to test several levels and set one explicitly. The developer should run his formula cases on Claude Sonnet 5.6 at several effort levels, compare the results, and put the chosen level in every request.